Turning down a Claude Enterprise member's request for a higher spend limit needs just the request's ID. Granting it needs that same ID plus the new cap as a string, for instance `amount="75000"`, because the request itself carries no requested amount. If the organization's own system tells the requester the outcome, pass `suppress_notification: true`, written `suppress_notification=True` in Python. The Spend Limits API endpoints are `POST /v1/organizations/spend_limit_increase_requests/{id}/approve` and `POST /v1/organizations/spend_limit_increase_requests/{id}/deny`.

```python
import anthropic

client = anthropic.Anthropic()

increase_request = client.beta.organization.spend_limits.increase_requests.deny(
    "slir_01AbCdEfGhIjKlMnOpQrSt", suppress_notification=True
)
```